**`stateByEngagement` and `ensureState(id)`**

`stateByEngagement` is the JavaScript `Map` that holds app state in the Contact Center web example of the Zoom plugin, a partner-built Claude plugin in anthropics/knowledge-work-plugins. Its keys are engagement IDs, and the variable `currentEngagementId` records which engagement is active. The helper `ensureState(id)` adds the default entry `{ notes: "", formDraft: {} }` only when the map has nothing for that ID, and it then returns the entry.

```javascript
const stateByEngagement = new Map();
let currentEngagementId = "";

function ensureState(id) {
  if (!stateByEngagement.has(id)) {
    stateByEngagement.set(id, { notes: "", formDraft: {} });
  }
  return stateByEngagement.get(id);
}
```